**Our prototype uses fast mode, and procurement wants production on Claude Platform on AWS. Anything to flag before we sign off?**

Flag fast mode first: it is not available on Claude Platform on AWS, so the production design can't rely on it there. Rate limits, which cap how many requests an organization can make over a period of time, carry over: the documented Claude API rate limits apply on Claude Platform on AWS as well. Billing and limit management are the parts that differ, so procurement and whoever manages your limits should review how both work on that platform instead of assuming the prototype's setup transfers unchanged.